**Q: I found `createEnrollmentURL` for user profiles in the Anthropic TypeScript SDK, so I guessed there'd be a matching `createActionURL`. Is there?**

No, action URLs are created through a sub-resource instead. Both beta calls take the user profile's ID first and send a POST, but they sit at different levels.

`createEnrollmentURL` is a method directly on `client.beta.userProfiles`. It calls POST /v1/user_profiles/{user_profile_id}/enrollment_url (singular) and returns a `BetaUserProfileEnrollmentURL`. For an action URL, call `create` on `client.beta.userProfiles.actionURLs`. It calls POST /v1/user_profiles/{user_profile_id}/action_urls (plural) and returns a `BetaUserProfileActionURL`.

```ts
client.beta.userProfiles.createEnrollmentURL(userProfileID, { ...params });
client.beta.userProfiles.actionURLs.create(userProfileID, { ...params });
```